An event production company grants temporary Claude allowances to festival-season staff and wants to undo them in autumn. The developer needs to know what to save at the moment each cap is written.

In the Spend Limits API (Claude Enterprise organizations only), `POST /v1/organizations/spend_limits` sets a per-user override and responds with the stored object:

```json
{
  "type": "spend_limit",
  "id": "spl_01RsTuVwXyZaBcDeFgHiJk",
  "created_at": "2026-05-11T10:02:44Z",
  "updated_at": "2026-05-11T10:02:44Z",
  "scope": { "type": "user", "user_id": "user_01AbCdEfGh" },
  "amount": "75000",
  "currency": "USD",
  "period": "monthly"
}
```

The `id` is the value to keep, because `DELETE /v1/organizations/spend_limits/{spend_limit_id}` takes it. `scope` names the member, `amount` is in minor units of `currency` (here $750.00), `period` is the enforcement window, and the two timestamps record creation and last update. Both calls need an Enterprise Admin API key with `write:spend_limits`.